**A conversation about winding down a project in Claude Enterprise**

Two administrators of a Claude Enterprise organization are closing a project with the Admin API.

**Mira:** I signed the contractor out everywhere with the beta sign-out request. The audit log export that I downloaded in claude.ai has nothing for it.

**Tom:** A sign-out that completes is in that export as `org_user_trusted_devices_revoked`. A request that stops partway isn't written to the audit log. We have the Compliance API, so look in the Activity Feed.

**Mira:** It's there, with `completed` set to `false`.

**Tom:** Then it stopped early. Send it again, since retrying is safe. When it completes, both places show the event, and the feed gives counts of the trusted devices and sessions that the request ended.

**Mira:** Would the **Sign out everywhere** action on the Members page log something different?

**Tom:** No, it records the same event.

**Mira:** Next, two invites. I called `DELETE /v1/organizations/invites/{invite_id}` on both with our `write:members` key, and one returned 400.

**Tom:** Only a `pending` invite can be withdrawn, which deactivates the link in its email. An `expired` invite returns 400, and so does an `accepted` one. What is its status?

**Mira:** Accepted.

**Tom:** That person is a member now, so remove the member instead.

**Mira:** Last item: deleting the project's group also returned 400.

**Tom:** Check its `source_type`. A value of `"scim"` means that our identity provider provisioned the group and owns it. Deleting it, renaming it and changing its membership all return 400 through the Admin API.

The withdrawal that succeeded used this Python SDK call:

```python
deleted_invite = client.organization.invites.delete("invite_01QrStUvWxYzAbCdEfGhIj")
```